Shorter prompts became eligible for caching with the May 28, 2026 launch of Claude Opus 4.8. The threshold on the new model stood at 1,024 tokens, below the one on Claude Opus 4.7. A developer checking whether a prompt was long enough to cache on `claude-opus-4-8` compared its size against that number, which is the model's minimum cacheable prompt length for prompt caching.